When a person must approve a destructive Claude API tool call before it runs, the check should sit inline, just ahead of the function call, and the manual agentic loop is the approach to use. Existing beta tool runner code differs by language. TypeScript's `runner.pushMessages` stops the function only if a `tool_result` is pushed for every call. Python's `runner.append_messages` does not stop it; leaving the loop with `break` does, and `runner.close()` should be called first because the call stays pending.